`mp-review` is the checking skill in the Mercado Pago plugin for Claude Code. Its job, in the words of the plugin's Claude marketplace listing, is "quality and security checks". One agent in the plugin routes to it and to three sibling skills: the `mp-integrate` wizard, the `mp-webhooks` receiver scaffold and diagnostics, and `mp-test-setup` for test users, credentials and test cards.